After months of prototyping, a platform administrator at a recipe website suspects that plenty of leftover test documents are still stored with Anthropic's API. She wants a short Go cleanup script that shows what is there and removes the ones she selects.

Two methods of `client.Files` in the Anthropic Go SDK (anthropic-sdk-go) do the work. `client.Files.List` accepts `anthropic.FileListParams`, sends GET /v1/files, and returns `(*pagination.PageCursor[anthropic.FileMetadata], error)`, a page of metadata records. `client.Files.Delete` accepts the file ID string and `anthropic.FileDeleteParams`, sends DELETE /v1/files/{file_id}, and returns `(*anthropic.DeletedFile, error)`. Since `Delete` addresses one file ID, her script calls it once for each file she chooses.

```go
page, err := client.Files.List(ctx, anthropic.FileListParams{})

// for each chosen fileID
deleted, err := client.Files.Delete(ctx, fileID, anthropic.FileDeleteParams{})
```